By default, the TypeScript client for Claude Models on Google Cloud (Anthropic managed), `AnthropicGoogleCloud` from `@anthropic-ai/google-cloud-sdk`, builds the address it calls out of three settings: `project`, `location` and `workspaceId`. Sending requests to a different address, such as a proxy, means replacing that derived value, either by exporting `ANTHROPIC_GOOGLE_CLOUD_BASE_URL` or by passing the `baseURL` option.

```bash
export ANTHROPIC_GOOGLE_CLOUD_BASE_URL=https://my-proxy.example.com
```